Lena, an IT support specialist, has set up a disposable macOS virtual machine to try the computer-use-best-practices project from Anthropic's claude-quickstarts repository. She wonders whether the Mac has granted the program what it needs to see the display and operate the mouse and keyboard, and which part of the code verifies that.

The file to open is `computer_use/preflight.py`. It checks two macOS permissions: Screen Recording and Accessibility. The check is Mac-specific, like the project itself, which targets macOS only.

Lena's virtual machine matters as well. The project strongly discourages running the agent outside a VM, because the agent has full control of the mouse, keyboard and screen, with no safeguards against capturing sensitive information in screenshots, deleting or overwriting data, or operating any application.